Two deployments of the same data-entry bot, which fills forms in an old desktop program by looking at the screen, behave differently after switching to Claude Opus 5.5. The copy on Amazon Bedrock runs normally. The copy on Google Cloud gets a 400 error from identical code.

The difference is the version of the computer use tool. Claude Opus 5.5 (`claude-opus-5-5`) launched on September 22, 2026 with these rules:

| Platform | Computer use on Claude Opus 5.5 |
| --- | --- |
| Claude API | Requires `computer_toolset_20260801`; `computer_20251124` returns a 400 error |
| Claude Models on Google Cloud (Google managed) | Requires `computer_toolset_20260801`; `computer_20251124` returns a 400 error |
| Amazon Bedrock | `computer_20251124` kept working |

The bot still declares `computer_20251124`, so the Google Cloud copy must move to the `computer_toolset_20260801` toolset. The Bedrock copy can stay on the earlier tool.